**Annotated trace: five turns with Claude API cache diagnostics switched on**

Cache diagnostics compares each request with the one before it on the server and reports where the two diverged. It is the alternative to logging and diffing payloads yourself, it is opt-in, and not every platform has it. This hypothetical trace shows how to read it.

**Turn 1.** There is no predecessor, yet the request still carries the object:

```json
"diagnostics": {"previous_message_id": null}
```

**Turn 2.** The request sets `previous_message_id` to the `id` of turn 1's response. The response has `diagnostics: null`. That establishes one thing: nothing diverged before the last breakpoint. It is not evidence of a cache hit, so the developer checks `usage.cache_read_input_tokens` separately.

**Turn 3.** The response contains `{"cache_miss_reason": null}`. This is a different null. The comparison wasn't ready in time, and the right move is to look at the following turn.

**Turn 4.** A deploy edited the system prompt. Now `diagnostics.cache_miss_reason.type` points at the system prompt. The field can name four places of divergence: model, system, tools or message history.

**Turn 5.** A retry helper had resent turn 4 without the `diagnostics` object, and turn 5 chains to that response's `id`. The type is `previous_message_not_found`, so no comparison took place. The same value typically appears when the previous request ran in another workspace or is too old. The value `unavailable` likewise means that nothing was compared.

Turn 5's gap is closed by including the object on every request, in every code path that calls the API, rather than only on the turns under investigation.